**Building an internal admin page where people edit agents in Claude Managed Agents. How do I keep a stale form from overwriting someone's newer edit?**

Send `version` with each `POST /v1/agents/{id}`, set to the version the form loaded. The value must be >= 1. This is the recommended default, and it fits interactive callers like your page.

```http
POST /v1/agents/agent_abc123

{"version": 7, "system": "You triage incoming bug reports."}
```

If 7 no longer matches the agent's current version, the API returns a 409. Handle it by re-reading the agent with `GET /v1/agents/{id}` and retrying. The mismatch produces the 409 even when the fields you send already equal the stored values, so a save with an outdated version fails even if it would change nothing.